An administrator who knows the ID of a federation rule (the rule tying an outside OIDC identity to Anthropic) and wants to read that single rule back sends `GET /v1/organizations/federation_rules/{federation_rule_id}` to the Claude API, with the ID filled into the path. The call does not work with an Admin API key. It needs an OAuth access token that has the `org:admin` scope. This operation, found among the Claude API's beta organization endpoints, is named Get Federation Rule.